**Q: How are the permissions for Zoom tracking fields split up?**

The TrackingField category of Zoom's classic OAuth scopes has three entries in the Zoom plugin's `classic-scopes.md` reference, part of Anthropic's knowledge-work-plugins repository:

- `tracking_fields:read:admin` ("View all users' tracking fields") covers listing tracking fields and getting a tracking field.
- `tracking_fields:write:admin` ("View and manage all users' tracking fields") covers creating, updating and deleting a tracking field.
- `tracking_fields:master` ("View and manage sub account user tracking fields") covers all five of those APIs: list, get, create, update and delete.

The master scope is the only one of the three listed with both the read and the write APIs, and it applies to sub account user tracking fields.